**Is it true that I can build and test an auth app with the Ory Claude Code plugin without having an Ory Network project?**

Yes. The ory-local-dev skill in the Ory Agent Plugin runs a local Ory stack for building and testing an authentication application without an Ory Network project. The stack has four parts: Kratos handles identity, Keto handles permissions, Hydra handles OAuth2, and a gateway runs on port 4000. This differs from the plugin's ory-auth-setup skill, which sets up a complete authentication system using Ory Network with Ory Elements as the UI layer.